Priya, an IT administrator, has been asked which of the people team's specialist systems are worth hooking up to Claude. The team keeps employee records in one product, applicants in another, and market pay figures in a third. The README of Anthropic's HR Plugin lists an MCP integration category for each, with example tools:

- **HRIS** (Workday, BambooHR, Rippling) enables employee data, org structure and PTO balances.
- **ATS** (Greenhouse, Lever, Ashby) enables the candidate pipeline, interview schedules and offer tracking.
- **Compensation** (Pave, Radford) enables market benchmarks and comp band data.

These product names are examples. If her company uses something else, Priya should check the plugin's CONNECTORS.md file, which holds the full list of supported integrations. The same file is where the README directs anyone who sees unfamiliar placeholders or needs to check which tools are connected.